The infrastructure lead at a language-learning app keeps model access narrow: the credential on the team's agent server may call only the models that the agents themselves use. Now the team wants session content reviewed for risky behavior, and she needs to know whether that list has to grow.

It might. Risk detection in self-hosted Claude Managed Agents requires Claude Haiku 5.5 at your inference provider, the service that the server sends its model calls to. The server's inference credential must be able to call this model ID:

```
claude-haiku-5-5
```

Before anyone clicks **Turn on risk detection** in the console, she should confirm with the team's provider that the server's credential can call Claude Haiku 5.5. The risk detection availability details describe what each provider needs. A release that includes risk detection and the `admin` role are also required.